**Who controls a shell session's lifetime?**

Starting a shell for Claude's commands, deciding how long to keep it running, and choosing the moment to restart it are all decisions made by the developer's application. The reason is that the Claude API is stateless: no part of the shell session is carried from one request to the next. The working directory and environment variables live in the bash process that the application keeps alive. This arrangement applies to the bash tool, `bash_20250124`, the client tool through which Claude requests shell commands.